A library director is retiring a scheduling tool that her staff have used for years and like. Her draft announcement is one email, sent the day before, listing the new tool's features.

Anthropic's Operations plugin includes a change-request skill, invoked as `/change-request`, that sets out five communication principles for a change:

- Explain the **why** before the **what**
- Communicate early and often
- Use multiple channels
- Acknowledge what's being lost, not just what's being gained
- Provide a clear path for questions and concerns

Measured against these, her draft needs several fixes. It should open with the reason for the switch, go out sooner and more than once, and reach staff through more than email. It should admit that a familiar tool is going away, and it should say where staff can bring questions and concerns.